**Q: When I run Binder Gauntlet on a single GPU machine, what is Claude Code actually doing, and where do my designs live?**

That setup is Route A in the guide for Anthropic's `binder-gauntlet` skill: Claude Code plus the skill on a GPU machine you control. Claude Code manages the loop. It chooses the site on the target, runs the tools, reads the results, applies the checks and writes the report. Because the design and prediction tools run on the same machine, there is nothing to set up between the session and the GPU. You need only Claude Code and the open-source tools. On the question of location, the guide says your compute, files and designs stay inside your own infrastructure.